**My test suite takes minutes. Could Claude notice the first failure scroll past and react before the run ends?**

No. The bash tool on the Claude API doesn't stream command output to Claude. The exchange has fixed steps: Claude replies with a `tool_use` block naming the command, your application runs it in its own bash session, and your application then sends a new request containing a `tool_result` block with the output. Claude learns what the command printed only when that next request arrives, so lines that `pytest` emits mid-run stay invisible to it until then. For long runs, set a deadline on the command, report a timeout as a `tool_result` with `is_error` set to `true`, and truncate lengthy output before returning it.